Copying a colleague's configuration seemed like a shortcut for the developer of a ceramics studio's kiln-scheduling agent, until it became unclear which lines mattered on a different cloud. On a self-hosted Claude Managed Agents server, `inference.provider` (`CMA_INFERENCE__PROVIDER`) picks where model calls go. It defaults to `anthropic`, and `bedrock`, `vertex`, `foundry`, and `gateway` are the other accepted values. Several neighboring settings apply only to certain providers:

- With `anthropic` alone: `inference.model_fallback`.
- With `bedrock` alone: `inference.api`, `inference.list_models`, and `inference.model_id_prefix`.
- With `vertex` alone: `inference.project_id`.
- With `bedrock` or `vertex`: `inference.region`.
- With `bedrock`, `vertex`, or `foundry`: `inference.model_id_overrides`.

The colleague's file was written for Amazon Bedrock and the studio runs on Google Cloud. The developer sets `inference.provider` to `vertex` and finds that, from this list, only `inference.region`, `inference.project_id`, and `inference.model_id_overrides` are relevant.